Several jobs stay with people when a law school clinic uses AI for a first draft. The student revises, obtains the flagged missing facts and decides whether the common approach taken in the draft suits this client. The professor reviews, and the student files per clinic procedure. Jurisdiction-specific research is still needed, since the tool only applies ingested local rules and flags those that are absent or possibly changed. Final work product, strategy, legal theory and filing are all disclaimed by the `/legal-clinic:draft` skill in Anthropic's claude-for-legal repository.